# Windsurf and typical AI coding assistants: the contrast in Anthropic's case study

Anthropic's customer case study on Windsurf says the company addresses two fundamental challenges in AI coding, speed and codebase understanding. Windsurf makes an AI-native IDE (Integrated Development Environment) and an agent called Cascade, both powered by Claude. The comparison reflects the claims of the case study and of Windsurf staff.

| Challenge | Many or typical AI assistants | Windsurf and Cascade |
|---|---|---|
| Speed | Force developers to wait for responses | Infrastructure expertise enables instant interactions |
| Codebase understanding | Struggle with complex applications | Understand and work with production code |

On speed, Anshul Ramachandran of Windsurf said: "Most AI systems make you wait around for results. We made ours fast enough to feel like a real-time collaboration with the developer."

The codebase row rests on the company's history. Its background in ML (machine learning) infrastructure and its years serving large enterprises produced systems for parsing and understanding complex codebases, and the case study says those systems complement Claude. Ramachandran argued that even the best AI models will fall short in production without such a foundation. His colleague Jeff Wang attached a number to the work: understanding the codebase, and improving that technology over time, led to a 38% improvement in how often developers accept Windsurf's AI suggestions.

Claude was chosen for a different job, which is understanding and reasoning about long sequences of development activity. The case study names no model version, but it says Claude's extensive context window lets Cascade keep track of the whole development session and draw on that history when choosing its next step.